**Decision guide: one frontier agent or a two-model team in Claude Managed Agents?**

Claude Managed Agents (beta `managed-agents-2026-04-01`) can run a task on one frontier agent, or on a team in which a frontier orchestrator plans while cheap workers execute. These questions help you choose.

*What is the workload made of?* The team suits tasks where judgment is the small part and mechanical reading is the large part. To verify twenty facts on the web against authoritative sources, for instance, a model has to take in hundreds of thousands of tokens of pages. A solo frontier agent pays its own rate for all of them, and that reading cost dominates.

*Can a cheap model handle the token-heavy leg?* This is the condition for the economics to hold. Web research meets it, and the same reasoning covers document review, log analysis and codebase sweeps.

*What evidence exists?* The Claude Cookbook orchestrator-pattern notebook of July 2, 2026 ran both options on one question, with the solo agent holding identical tools and held to an identical verification standard. Its authors reported that reading volume came out about equal, and that between 84% and 98% of the team's input tokens fell under the worker rate. They made those runs before the notebook adopted the `multiagent_20261001` type.

*How do you check it on your own task?* Run a rigor-matched solo control, then compare the bills. In a multiagent session, each thread carries typed cumulative usage, and its `usage.list_cost` lets you attribute cost thread by thread. Because each worker instance works in its own session thread, this shows where the spending went.

*What limits the spending?* An orchestrator can fan work out to parallel workers, and a session budget is the guardrail on that fan-out.